The cost and usage endpoints of the Claude Enterprise Analytics API report token usage and cost over time, per user and for the organization, on usage-based Enterprise plans. On seat-based Enterprise plans the same endpoints reflect usage credits only. Engagement and adoption data carries no such plan condition, since every Claude Enterprise plan receives it from the API.